An event planner, Hana, wants each new vendor added as a row in her tracking table, and she later wants to mark one as paid without wiping its other details. The notion-api skill in the claude-tag-plugins repository covers both steps. `POST /pages` in the Notion API creates a page:

```
POST /pages
{parent, properties, children?, icon?, cover?}
```

The `parent` decides what is made: a `data_source_id` creates a row, and a `page_id` creates a sub-page. The optional `children`, the page's content blocks, hold at most 100 blocks. To change the page later, Hana uses:

```
PATCH /pages/{id}
{properties?, archived?, icon?, cover?}
```

Properties left out of that body stay unchanged, so she sends only the paid field and the vendor's other values remain as they were.